**Q: As an admin, can I upgrade everyone's classic Claude projects to the new kind?**

No, not on other members' behalf. A classic project is the older, folder-style Claude project that groups chats with files and instructions, and only the member who created it can upgrade it to the redesigned kind. Upgrading is optional. Anthropic's November 30, 2026 announcement of the beta for Team and Enterprise plans also lists limits on eligibility: shared projects and some others can't be upgraded, and organizations with custom data retention can't upgrade at launch.